Eleven tools make up a Claude marketplace plugin for parties to a real estate closing who work with a title company. Four have "order" or "orders" in their names: `list_orders`, `get_order_details`, `show_order_progress` and `place_order`. Two name documents, `get_document` and `ask_document_question`, and two name messages, `draft_message` and `send_message`. The remaining three are `get_current_user`, `list_title_companies` and `missing_functionality`. The plugin that provides this set to Claude is Qualia Connect.